Halfway through a three-stage release, Jonas gets pulled into a meeting. When he returns, he wants the next Claude Code command to know which stage was finished and which commit he was shipping.

The command-development skill's `advanced-workflows.md` reference, part of the plugin-dev plugin in `claude-plugins-official`, handles this with a state-carrying workflow. Slash commands maintain state between invocations by writing it to a file that later commands read. In the deployment example, the first command saves state to `.claude/deployment-state.local.md`, and the next command, `/deploy-test`, begins by reading that file and then updates the state.

Four benefits are listed for the pattern:

- persistent state across commands
- clear workflow progression
- safety checkpoints
- resume capability

Resume capability is the one Jonas needs, since the record of his progress sits in the file between one command and the next.